**Per-session certificate file: requirements**

The per-session certificate file is what a Claude Code self-hosted runner (v2.1.283 or later) builds to check Anthropic-managed git when `GIT_SSL_CAINFO` is set. It needs a system CA bundle on the runner host at `/etc/ssl/certs/ca-certificates.crt` or `/etc/pki/tls/certs/ca-bundle.crt`. It also needs a `GIT_SSL_CAINFO` file that the runner's user can read, that holds PEM `CERTIFICATE` blocks, and that is at most 1 MiB. Self-hosted environments are in public beta on Team and Enterprise plans.